Poetry-workshop software has a "talk only" mode in which the agent should have no tools. The mode works for one agent and fails with a 400 error for another, though both requests send the same empty tool list. The failing agent is the one with skills attached.

In Claude Managed Agents (beta), skills require the `read` tool. A session override (`type: "agent_with_overrides"`) that sets `tools` to `null` or `[]` is therefore rejected whenever the session's effective `skills`, meaning the value it would run with after overrides, is non-empty. When the effective `skills` is empty, the override clears `tools`. Since `skills` can always be cleared, this Python request removes both:

```python
session = client.beta.sessions.create(
    agent={
        "type": "agent_with_overrides",
        "id": agent.id,
        "skills": [],
        "tools": [],
    },
    environment_id=environment.id,
)
```

The agent itself keeps its tools and skills for other sessions.